**Q: If I build something on MCP, am I stuck with Claude only? I don't want to redo the work for every tool my team uses.**

You aren't limited to Claude. MCP (Model Context Protocol) is an open protocol supported across a wide range of clients and servers. AI assistants that support it include Claude and ChatGPT. Development tools that support it include Visual Studio Code, Cursor and MCPJam, and many others do as well. That breadth makes it easy to build once and integrate everywhere, which addresses your worry about repeating the work for each assistant or editor on your team.